Each night a greenhouse monitoring company pushes its plant-care assistant's settings from a config file. The developer wrote comparison logic to skip the push when nothing differs, fearing hundreds of identical entries in the history.

That guard is unnecessary in Claude Managed Agents (beta header `managed-agents-2026-04-01`). An agent update produces a new version only if the configuration really changes. When the update matches the current version, it is a no-op: nothing is created, and the existing version comes back.

```python
result = client.beta.agents.update(
    agent.id,
    description="Answers plant-care questions.",
)
print(result.version)
```

Run this Python call twice with no edits in between, and the second run prints the same number as the first. One exception matters: if the request supplies a `version` that doesn't match the agent's current one, it returns a 409 even when the fields equal the stored values.